**Notices that don't block a workflow run (TypeScript Agent SDK)**

Suppose local git state no longer matches the pushed branch that a cloud session is going to clone. The `Workflow` tool can flag that situation without blocking the run, and it does so through the `warning` field of `WorkflowOutput`. A failed syntax check is reported separately in `error`, whose presence means the workflow never started. Code should therefore handle the two fields differently:

```typescript
function check(output: WorkflowOutput) {
  if (output.error) throw new Error(output.error);
  if (output.warning) console.log("Heads-up:", output.warning);
}
```